`pia-generation`, the Privacy Impact Assessment (PIA) skill in the privacy-legal plugin of anthropics/claude-for-legal, includes a step asking whether a PIA is actually needed. It instructs Claude to consult two things. The first is the team's house trigger, kept in the plugin's configuration. The second is research into the mandatory-assessment triggers of each applicable regime, for which Claude is told to cite primary sources and verify that they are current.